A reviewer at a home repair marketplace is asked to approve a colleague's self-written AWS provisioning code. The only evidence attached is a screenshot of a passing check in the Claude Console.

The code builds an Amazon S3 bucket for customer-owned storage in Enterprise Frontier Safeguards (EFS, in beta), where a workspace's Sealed Safety Data stays in the customer's cloud account. A pass from **Test setup** leaves three areas unverified:

- **Bucket policy:** only the two statements that refuse other setups' roles are checked.
- **S3 Inventory:** the configurations aren't checked at all.
- **KMS key:** the test confirms only that Anthropic can use the key through Amazon S3, and ignores the key's policy and settings such as rotation.

Because the setup used custom tooling, the reviewer compares these parts herself against the CloudFormation template from the **Connect storage** dialog.